`/marketplace/apps/{appId}/requests` is a Zoom Marketplace API path with three methods, according to the Zoom plugin's reference in Anthropic's knowledge-work-plugins repository. GET gets an app's user requests, PATCH updates an app's request status, and POST adds app allow requests for users. A neighbouring path ending in `preApprove` takes POST and updates the app's pre-approval setting. Operation IDs are on the right.

```
GET   /marketplace/apps/{appId}/requests     getAppUserRequests
PATCH /marketplace/apps/{appId}/requests     updateAppRequestStatus
POST  /marketplace/apps/{appId}/requests     AddAppAllowRequestsForUsers
POST  /marketplace/apps/{appId}/preApprove   Updateapppreapprovalsetting
```